**The two kinds of blank rows in a doubly grouped report**

A Usage and Cost Analytics API report grouped by project and by project tag together (beta, header `analytics-usage-cost-2026-08-24`) displays two expected kinds of blank rows separately. In the first kind the project ID is missing, and the tag value is then always missing too. In the second kind the project ID is present without a tag value. That row covers usage in a project that had no value for the tag when the usage occurred, for instance an upgraded project whose tags weren't copied.